The `max_tokens` parameter is a hard limit on total output, meaning thinking plus response text together. The Java and PHP SDKs write it `maxTokens`, and the C# and Go SDKs write it `MaxTokens`. Since higher effort levels spend more tokens, the limit has to be large at those levels, and the threshold depends on the model:

| Model | Set a large limit at |
| --- | --- |
| Claude Fable 5.1 | `high` and above |
| Claude Fable 5 | `high` and `xhigh` |
| Claude Opus 5.5 | `xhigh` or `max` |